Claude Dashboards, Anthropic's beta feature for building dashboards from a plain-language question, exposes how each chart was produced: every chart shows the query behind it. A user looking at a chart on a dashboard that Claude built can therefore read the query that the chart is based on. Anthropic stated this in its October 8, 2026 changelog entry.